# Rollout Runbook: Runtime Behavior to Check When Shipping `anthropic` Python SDK 1.x

Some changes in version 1.x of the `anthropic` Python SDK depend on the environment or on the values sent. Check these three areas before a release.

**Bedrock region.** A service that builds `AnthropicBedrock()` or `AsyncAnthropicBedrock()` with no discoverable region fails at construction with `ValueError`. On 0.x the same code warned and used `us-east-1`. The SDK tries `aws_region=` first, `AWS_REGION` or `AWS_DEFAULT_REGION` second, and the region of the boto3 session or `aws_profile` last. Hardcode `"us-east-1"` only after confirming that the old implicit default was really the region in use.

**Telemetry.** Two things can affect monitoring. Bedrock streams now skip event types that the SDK does not know, and the one known case is the `amazon-bedrock-invocationMetrics` frame: code that consumed it loses the data, while code that filtered it out can be deleted. Separately, the SDK's HTTP layer is now `httpx2`. Instrumentation that patches `httpx`, such as OpenTelemetry and Sentry, is covered by an alias call made first in the application's entry point:

```python
import httpx2
httpx2.alias_httpx()
```

That call is also the alternative to editing `httpx` imports, and it covers the mocking libraries `respx`, `pytest-httpx` and `vcrpy`.

**Outgoing headers.** `default_headers`, `extra_headers`, `with_options(default_headers=...)` and `ANTHROPIC_CUSTOM_HEADERS` are merged case-insensitively, and a later entry wins over an earlier one with the same name. Where two casings of one name were meant to send two lines, send a single comma-joined value. Any `bytes` header value now raises until it is converted with `.decode()`.